Dmitri administers Google Workspace for an architecture studio. Several designers have asked him to make it possible for Claude to work with the company's Docs, Sheets and Slides, and he wants to know what he, as the Google admin, has to set up.

What the designers want is the Google Workspace connectors, links between Claude and Google's services that allow live editing of Google Docs, Sheets and Slides. These connectors have setup steps for a Google Workspace admin, and Dmitri finds them in the support article "Use Google Workspace connectors" at https://support.claude.com/en/articles/10166901-use-google-workspace-connectors.

If the studio also wants the Gmail connector and is on a Claude Team or Enterprise plan, there is a step on the Claude side too: Gmail does not appear in members' connector lists until an Owner or Primary Owner enables it for the organization.